**`permission_error` when the endpoint rejects a customer token**

`403 permission_error` without an error code can mean that a linked billing customer's access token was presented to a Claude API endpoint that doesn't take it. Message Batches is one such endpoint. In this Claude Platform beta, the correction is a change of credential: send the same request authenticated as your app's operator service account.